A platform engineer at a research institute built an in-house tool that downloads web pages and exposed it through an MCP (Model Context Protocol) server. So far he has asked staff to tell Claude to use it, which they often forget. He wants every page fetch to go through his tool.

Claude Desktop v18.19841.1 (2026-12-01) added `replacesBuiltinTools` for third-party (3P) deployments. It belongs on an entry in `managedMcpServers`, and it lets web fetch get every page through an organization's own MCP tool. The engineer sets it on the entry for the server that holds his download tool.

He must check the other entries before rolling it out. `replacesBuiltinTools` has to be set on one server only, or web fetch turns off.